An event handler in an insurance claims-sorting tool crashes on a lookup: it fetches the job record by id for every failure report, and one report arrived with no id.

The tool uses dynamic workflows in Claude Managed Agents (beta), where an agent starts workflow runs for work with many pieces. The `workflow_run.error` event covers two cases: an error in an existing run, and a start that the server refused. In the second case no run was created, so `workflow_run_id` is `null`.

The fix is to check `workflow_run_id` before the lookup. A real id attaches the error to that run's record, while `null` gets logged as a refused start. Either way the event carries `error`, holding `type` and `message`. Those are the same fields as `result.error` on `workflow_run.status_ended`, so one parsing function can read both.